**Q: I know roughly what a type in the Claude Java SDK is called, something with "search" in it, but not the real name. Any fast terminal trick?**

List the contents of the `anthropic-java-core` jar and filter them with a case-insensitive grep:

```
jar tf <anthropic-java-core jar> | grep -i <term>
```

Fill in the path to your copy of the jar, and use `search` as the term. For a class or a builder method name, `javap` is the other option:

```
javap -classpath <jar> com.anthropic.models....
```

Complete the trailing part with the class you want to inspect. Both commands are quick enough for locating names in the Anthropic Java SDK. Don't compile and run a separate reflection program for this, because its first build can be slow enough to get backgrounded. Write your code with the names you found and compile it.